Titan Email is a plugin listed in the Claude marketplace. It works through Titan MCP, the integration that connects Claude to a user's Titan business email account. The plugin's listing names four kinds of content that become accessible to Claude once the connection is made: email, calendar, tasks and contacts. The listing describes all four as reachable "through Titan's secure MCP integration."